Scrolling through a running log of round notes, the manager of a public library's Claude-powered book recommendation bot cannot tell what she is being asked to approve. The developer had simply appended observations as the tuning went along.

The hill-climbing workflow for Claude apps (`/claude-api hillclimb`) gives `narrative.md`, the written account of the run, a fixed final shape. When the loop ends, it is rewritten one last time with the final status table kept on top. Below the table comes a four-part executive summary under these headings:

- **Recommended change**
- **Versus baseline**
- **Why trust this**
- **What else was tried**

After that rewrite, `report.html` is regenerated one last time. It is where the manager goes for per-case detail beyond the table and summary.